**Detecting left-out words in a chat-form remote session**

To tell whether words were left out of a `user` message in a remote session that the Compliance API delivers as the user's chat, check the boolean `truncated` on the `text` block. Searching the text for a visual marker gives wrong answers both ways, because users can write the marker themselves and not every omission receives it. The marker in question is a paragraph consisting of exactly `[…]`.